Writers at a documentation company share Markdown files with an agent built on the Claude API. The agent reads a page, works for a while and then rewrites it with a shell command. Twice now, a writer has fixed a paragraph in the meantime and watched the fix vanish under the agent's version.

This calls for a staleness check: a test, at write time, of whether the file still matches what Claude saw. A dedicated `edit` tool can reject a write if the file changed since Claude last read it. The developer's harness, the code that handles Claude's tool calls, receives each edit as a distinct action with typed arguments, so it has a place to make the comparison and refuse.

Bash can't enforce that invariant, because the harness sees only a command string. The developer promotes editing from bash to an `edit` tool and performs the check there.